When a Claude Enterprise organization's attempt to write a Plugin's installation setting fails with HTTP status 403, the response body can carry a specific code in `error.details.error_code`. General HTTP errors are possible as well, as they are for any method. For the Claude Plugins API's Set Plugin Installation Setting endpoint, the specific code that comes with status 403 is `sandbox_egress_restricted`.